**Q: I mounted a repo when starting a Managed Agents session and never saved any ID for it. Can I look up what's attached? I'm on the Go SDK.**

Yes. Things mounted into a Claude Managed Agents session, such as GitHub repositories, are session resources, and `client.Beta.Sessions.Resources.List` in the beta namespace returns them for a given session ID:

```go
listed, err := client.Beta.Sessions.Resources.List(ctx, session.ID, anthropic.BetaSessionResourceListParams{})
if err != nil {
    panic(err)
}
repoResourceID := listed.Data[0].ID
```

The session ID is positional, and the `anthropic.BetaSessionResourceListParams` struct can be empty. Results are in `Data`, where each item has an `ID`. The snippet reads the first item with `listed.Data[0].ID`. You need that resource ID for `client.Beta.Sessions.Resources.Update`, for example to rotate a repository's authorization token.